Halfway through an automated rewrite of a help center's articles, a support manager notices two things on different days. On Tuesday, the agent is doing fine but should also use the product's new name. On Thursday, it is working through the wrong folder altogether. The developer's current tool offers only "wait" or "throw it away and start over."

Claude Managed Agents (beta) gives a running session, meaning a live agent instance working on a task, two further controls. To steer, the application sends additional user events, which guide the agent while it runs. Events are the messages exchanged between the application and the agent, so a correction travels the same way as the original request. To change direction, the application interrupts the agent.

Tuesday's note about the product name is a steering event. Thursday's wrong folder calls for an interrupt.